**Q: We want to rebuild our system from scratch and change what it does. What do we need to pin down before starting?**

In Anthropic's guide "How to prepare for AI-driven code modernization projects," that project is a reimagine: a greenfield rebuild on a new architecture with modified behavior, chosen when the behavior needs to change alongside the code. Its target, the end state the new code must reach, includes everything a transform (a cross-stack rewrite with behavior held fixed) requires: a runtime version and package set, along with the language, frameworks and architectural conventions to follow. A reimagine adds a written behavioral spec for the new system. The authors say this takes additional work, because the spec should be detailed, written down and agreed with user groups.